**What External Storage is in the Claude API**

External Storage is a beta resource of the Claude API that represents a storage bucket in the organization's own cloud account. Anthropic writes inference data to that bucket from each Workspace the storage is attached to. The API describes the resource with a `BetaExternalStorage` object, whose `type` field is shown as `"external_storage"`. That object is what the Activate External Storage method, `POST /v1/organizations/external_storage/{external_storage_id}/activate`, returns when it verifies pending storage and makes it available.